A field technician drives between four towns a day. The local-conditions tile Claude made for her iPhone still reflects the depot long after she has left, and she wants it to follow her route.

Custom widgets in Claude for iOS, in beta on the Pro, Max, and Ultra plans, have a setting for this: Update when you move. Turning it on makes a widget update as she moves. iOS then asks to always allow location.

The setting reaches further than one tile. Turning it on applies to all of her location widgets, and it allows the widget to access her location in the background. She can change this permission at any time in iOS Settings. Precision is a different switch: location is rounded to about one kilometer by default unless she turns on Exact location on the widget's page.